**For a fallback credit continuation, can I append the refused response's content to my messages exactly as it came back?**

Clean it up first. Fallback credit (Claude Platform beta, header `fallback-credit-2026-07-01`) lets another model continue a refused response, billed at cache read prices when you send the refusal's credit token. Two edits prepare the assistant message: remove every `tool_use` block, then trim trailing whitespace from the final block if it is text. In the Python SDK:

```python
blocks = [block for block in response.content if block.type != "tool_use"]
if blocks and blocks[-1].type == "text":
    blocks[-1] = blocks[-1].model_copy(update={"text": blocks[-1].text.rstrip()})
retry_messages = [*messages, {"role": "assistant", "content": blocks}]
```

Send `retry_messages` to the fallback model with the token in `fallback_credit_token`. Skip the continuation only when `stop_details.fallback_has_prefill_claim` is `false`.